Enterprise Managed Auth sign-ins, which connect Claude Team and Enterprise plan users to a connector automatically, don't use a client ID and secret that the developer entered in the developer portal. A developer whose connector has Claude registered that way should email `mcp-review@anthropic.com` with the listing's name and its exact server URLs. The secret must be left out of the email.